**Four mistakes to avoid when rolling out Claude user profiles on Amazon Bedrock**

User profiles attribute Claude requests to end customers. On Amazon Bedrock, the rollout involves linking AWS accounts to the Anthropic organization that creates the profiles, then sending each profile's ID in the request body. Two of the mistakes below concern links and two concern code.

**Linking before the organization is settled.** You cannot unlink an account or project on your own, so decide which organization holds your profiles first. If you offer your end customers zero data retention (ZDR), also work out with your Anthropic account team how to separate traffic before you create any link.

**Starting a link in the wrong place.** An AWS account for which you want Enterprise Frontier Safeguards or ZDR must always have its link started from AWS, and your Anthropic account team can explain how. The Verification Portal is for all other accounts. After linking those, let your account team know which ones you linked.

**Trusting an older SDK client.** For Claude on Amazon Bedrock (`bedrock-runtime`), the client is `AnthropicBedrock` in Python, `AnthropicBedrockClient` in C#, `bedrock.WithLoadDefaultConfig()` in Go, `BedrockBackend` in Java, `Bedrock\Client` in PHP, `Anthropic::BedrockClient` in Ruby, and `bedrock::Client` in Rust. Its latest version takes the ID just as the client for Claude in Amazon Bedrock (`bedrock-mantle`) does. An earlier version leaves requests unattributed unless you add the ID yourself. Upgrading has a precondition: check which models need an earlier SDK version.

**Using one body layout for both `InvokeModel` and `Converse`.** These operations expect the field in different places. `InvokeModel` takes `user_profile_id` at the top level of the body, while `Converse` takes it inside the body's `additionalModelRequestFields` object.